**Q: What setup do I need to run the Claude Cookbook notebook that generates synthetic prompt test data? Do I paste my API key into a cell?**

There is no key-pasting step in the notebook's setup. "Generate synthetic test data for your prompt template" (August 16, 2024) installs three Python packages and calls `load_dotenv()`, which reads `ANTHROPIC_API_KEY` from a `.env` file if one is present. It then creates the client and picks the model:

```python
%pip install -q anthropic IPython python-dotenv

import re
import anthropic
from dotenv import load_dotenv

load_dotenv()  # reads ANTHROPIC_API_KEY from .env if present
CLIENT = anthropic.Anthropic()
MODEL_NAME = "claude-sonnet-5-5"
```

`anthropic.Anthropic()` is called with no arguments, and the model name is stored in `MODEL_NAME` as `claude-sonnet-5-5`.